# How to Prepare Discovery and Demo Calls With the Common Room Call-Types Guide

These steps follow the call-types guide in the call-prep skill of the Common Room plugin, which is partner-built and published in Anthropic's knowledge-work-plugins GitHub repository. The plugin grounds its output in Common Room signal data: 1st-party product signals, 2nd-party community signals, 3rd-party intent signals, and research from RoomieAI and Spark.

## For a Discovery call

The purpose is to learn the prospect's pain, context and fit.

1. Find the signals that triggered the meeting.
2. Write open-ended questions, each tied to those signals.
3. Use Spark persona and activity data to form a hypothesis about the prospect's primary use case.
4. Arrange talking points in the guide's order: "Signal -> question -> how you might help."

Under that structure, the question comes before any account of what you could do for the prospect.

## For a Demo call

A Demo is meant to show the product in the context of the prospect's specific needs.

1. Note the features the prospect has already explored.
2. Note any competitors in their stack.
3. Identify the audience as a technical evaluator or an economic buyer, and set the depth of the demo to match.
4. Pick 1-2 features to highlight, based on the prospect's known activity.

## How the two differ

Activity data feeds both calls but yields different things. Discovery prep turns it into a hypothesis about the use case. Demo prep turns it into a short list of one or two features. The technical-evaluator versus economic-buyer check appears only in the Demo steps, and the three-part talking point structure is given only for Discovery.